**`status` and `name` on the API key update call**

`status` and `name` are keyword arguments of `client.beta.organization.api_keys.update()` in the Anthropic Python SDK. Setting `status="inactive"` deactivates the key, while `name` renames it. The key is selected by its `apikey_...` ID, given positionally, and a single Claude Admin API call can carry both changes:

```python
client.beta.organization.api_keys.update("apikey_...", status="inactive", name="New Key Name")
```

SDK releases from August 26, 2026 on include the method; TypeScript spells the resource `apiKeys`.